https://www.anthropic.com/claude-sonnet-5-system-card leads to the system card for Claude Sonnet 5, the model with the Claude API ID `claude-sonnet-5`. The card presents the safety evaluations of Claude Sonnet 5 along with the deployment decisions that were made for it. Anyone conducting a safety review of this model, which was released June 30, 2026 and is now a legacy model, can read it there.